A single doc to read on Sunday night, with a one-paragraph agenda per meeting and the top three meetings flagged for prep, comes from one request in Claude Cowork. The request names four kinds of context to collect, and it is the week-ahead prompt:

```
Look at my calendar for next week.
For each meeting, pull the context: the last time we met,
related Slack threads, attached or mentioned docs, and open items I owe them.
Draft a one-paragraph agenda for each and flag the three I most need to prep for.
Write it all to a single week-ahead doc for Sunday night.
```